Pooja Brown, CTO of Tribe AI, said in Anthropic's case study that Tribe measured the time from an engineer joining to that engineer's first pull request (PR), and that the figure used to be three to four months. New engineers later shipped code changes in under five days. Brown's explanation was that frontier models like Claude had given Tribe the tools and access to supply engineers with the right context.